`levers.md`, `measuring.md`, `search.md` and `latency_probe.py` are the four supporting files of the claude-api skill's `latency-optimize` workflow, which cuts time per completed task in Claude API applications. All four live under `shared/latency-optimization/`. The first describes each lever, meaning a kind of change that can shorten the wait. The second deals with timing: logging, percentiles, comparing two versions and the probe. The third weighs many changes against each other on an eval. The fourth is a script that times one request shape without running the app.